**Q: I maintain a Claude Code plugin and figured `${user_config.*}` references could go anywhere in it. Now I'm getting plugin errors. Which places reject them?**

Claude Code reports a plugin error when `${user_config.*}` is referenced in any of three places: a shell-form command, a plugin monitor's command, or the `headersHelper` of an MCP server. Each has its own message:

```text
references ${user_config.*} in a shell-form command
Monitor "<name>" from plugin <plugin> references ${user_config.*} in its command
headersHelper for MCP server '<name>' references ${user_config.*}
```

The wording tells you where to look. The monitor message names both the monitor and the plugin, and the `headersHelper` message names the MCP server.